**Rewriting async tool results into single final results seems purely cosmetic. Can it actually break anything?**

It has two real effects in the Claude Messages API. Turning async calls into ordinary calls means editing `messages`: you replace a call's first result and remove its late results, the ones that followed. Those edits invalidate the prompt cache from the first edited message on, so changing an early message loses more of the cache than changing a recent one. If the fix also has you remove the wait tool, the cache is invalidated from the start.

The second effect concerns thinking. When responses in the conversation contain thinking blocks, the edits can fail the prefix check, so look for thinking blocks before you rewrite the history.